A dental receptionist named Priya wants a new position but has firm limits. She needs a short commute or work from home, a certain level of pay, and a posting recent enough to still be worth answering. Scrolling through every opening in her city would take her evenings.

The ZipRecruiter plugin for Claude handles this in two steps. She first searches by job title or by location, and the location can simply be jobs near her. She then narrows the results. The plugin filters by salary, by distance, by remote or work from home, by part time or full time, and by date posted. Each of Priya's limits matches one of those filters: distance or remote for the commute, salary for the pay, and date posted for how fresh the opening is.